To harden Claude Code against the NTLM credential-leak vector, version 2.1.234, dated August 17, 2026, tightened the remaining file accesses that happen before approval. File uploads, workflow scripts, CLAUDE.md includes, session restore and remote file reads all started refusing one kind of path. That kind is the Windows NT-namespace path, recognizable by its prefix:

```
\??\
```